**Design note: shortening history in a tutoring app without hand-editing messages**

*Context.* Our tutoring app calls the Messages API on the Claude API. When a lesson grows long, the app rewrites old messages into its own summary. Two betas from September 14, 2026 bear on this design.

*Decision 1: measure the edits first.* Thinking blocks are subject to a prefix check, which edits to `system`, `tools` or earlier messages can fail. With the `thinking-binding-controls-2026-08-01` beta header, `input_transformations` gained a second entry type, `thinking_mismatch_allowed`. Each such entry names a thinking block that failed the check and was passed to the model unchanged, since the API didn't enforce the check on that request. We will log these entries, trace each one to the code that made the edit, and only afterward enforce the check with `prefix_mismatch_behavior`.

*Decision 2: let the API write the summary.* On-demand compaction is in beta under the `compact-2026-09-04` header. The app sends the older messages with the top-level `compaction` parameter and receives a signed `compaction` block that summarizes them. Subsequent requests open with that block, and the summarized messages are left out.

*Decision 3: compact between exercises.* The timing is ours to choose, and the compaction request can run in the background. We will trigger it when a student finishes an exercise.

*Decision 4: keep the latest turns verbatim.* Recent turns can follow the summary word for word, so the student's current working is not paraphrased. On models with preserved thinking, the thinking inside those retained turns can stay valid. That benefit is conditional on the model.